Marcus manages accounts for a hotel group with several brands, each with its own Claude Enterprise organization. To keep lists tidy, he would like each brand's admins to see only the user groups meant for that brand.

In Claude centralized management, a beta on Enterprise plans, groups are managed on the Groups page of the parent organization's console at admin.claude.com. The page holds directory groups synced from the identity provider along with groups created by hand. The control Marcus is describing is group availability, which will let a company choose which child organizations, the individual Claude organizations under the parent, can see and use each group. It isn't available yet. Until it is, every Enterprise child organization admin can see every group under the parent, so each brand's admins see the other brands' groups as well.